# Worked Example: Pricing a Product-Photo Description Job on Claude Fable 5

A retailer wants written descriptions for its catalog photos. Claude Fable 5 suits the shape of the task, since it accepts both images and text and produces text. The team estimates 20 million input tokens and 2 million output tokens in total.

**Do the limits matter?** Each description is short. Claude Fable 5 has a 1M-token context window and a 128K-token max output, which is the synchronous Messages API limit. Claude Fable 5.2, Opus 5.6, Sonnet 5.6 and Haiku 5.5 carry the same two figures.

**What is the base cost?** Prices are per million tokens (MTok), and the token counts are assumed equal across models.

| Model | Input / output per MTok | Job total |
| :-- | :-- | :-- |
| Claude Fable 5 | $10 / $50 | $300 |
| Claude Fable 5.2 | $8 / $40 | $240 |
| Claude Opus 5.6 | $4 / $20 | $120 |
| Claude Sonnet 5.6 | $2 / $10 | $60 |
| Claude Haiku 5.5 | from $0.10 / $0.50 | from $3 |

Claude Fable 5 is the most expensive of the five. Batch API requests take 50% off both input and output, which brings its total to $150.

**What does caching the style guide cost?** As a separate calculation, suppose a 50,000-token style guide is stored in the prompt cache on Claude Fable 5. Sent as ordinary input, it costs $0.50 each time. A 5-minute cache write at $12.50 / MTok costs $0.625, and a 1-hour cache write at $20 / MTok costs $1.00, both above the base input price. Each later cache read, at $1 / MTok, costs $0.05.